On Monday, an online furniture retailer's administrator set a rule that new Claude Platform workspaces must use the company's own bucket. On Tuesday, the team building a product-description generator couldn't create the workspace it needed. The company had never added a bucket.

The cause is the order of steps in Enterprise Frontier Safeguards (EFS), which is in beta. A bucket must be added, or a customer-managed key registered, before the policy for new workspaces requires it. Otherwise, no one can create a workspace that keeps Sealed Safety Data: the prompts, responses and model reasoning encrypted in Anthropic's format.

To fix it, the administrator opens the Data retention page in the Claude Console, selects **Organization**, and sets up the bucket. Workspaces can use it once **Test setup** passes. A key, if the policy requires one, is created in the company's key management service and registered under **Encryption keys**.